**Customizations that survive a ban on user mods**

Status lines, the `/goal` command, hooks that users define in settings files, and hooks declared in plugins' `hooks/hooks.json` all continue working after an administrator shuts out user-installed Claude Code mods (plugins that execute code within Claude Code). Built-in mods like `AGENTS.md` support stay active too, and each is controlled by a separate switch of its own. The managed settings option with this limited reach is `allowManagedModsOnly`.